**Worked example: checking the tracker, then closing one gap**

A compliance lawyer uses the Regulatory Counsel plugin (regulatory-legal) from Anthropic's claude-for-legal repository, which diffs new regulations against a policy library and surfaces gaps. She wants to see what is outstanding and then close one item, using the plugin's `gaps` skill.

**First request.** She runs the skill with no argument:

```
/gaps
```

The skill's instructions have Claude begin by reading the tracker file at `~/.claude/plugins/config/claude-for-legal/regulatory-legal/gap-tracker.yaml`. Since she supplied neither `--close` nor `--accept`, the default branch applies, and Claude is to report the gaps that remain open, by age and materiality.

The layout of that report is not defined in the `gaps` skill. It lives in a companion reference skill called gap-surfacer, which Claude is told to load before doing substantive work. Besides the status-report format, gap-surfacer holds the detailed tracker schema, the reminder cadence, the close and risk-accept modes, the consequential-action gate and the owner-notification logic. That last item carries a firm condition: "per-send confirmation, no exceptions".

**Second request.** One gap on the list has been dealt with, so she runs the skill again, replacing `GAP-ID` with that gap's identifier:

```
/gaps --close GAP-ID
```

The sequence again starts at `gap-tracker.yaml`, because reading the tracker is step one in every mode. This time the `--close` branch applies, and its instruction is to mark the gap closed with a resolution note. The detailed rules for the close mode come from gap-surfacer.